**Early access to Claude Platform capabilities**

New model capabilities and experimental features can be reachable on Claude Platform ahead of their inclusion in the standard API. The advisor tool is in that stage: it has beta status, and it allows an executor model to consult a stronger advisor model mid-task. A Messages API request gains access to it by carrying the value `advisor-tool-2026-03-01`. Values of this kind, which open up functionality that is not yet standard, are called beta headers.